**Q: If a customer owns the bucket under Enterprise Frontier Safeguards on Bedrock, I assume they get a full copy of everything we send to Claude, prompt and tools included?**

They don't. When the end customer holds the S3 bucket and KMS key for Enterprise Frontier Safeguards (EFS) on Amazon Bedrock, the transcripts they receive omit two things from your platform: the system prompt and the tool definitions.

This affects how you build requests. An end customer who holds the bucket and key is also the one who reviews Safety Cases, and their reviewers can't see anything you placed in the system prompt. Content that comes from that customer's users should therefore stay out of the system prompt.